The `clear_thinking_20251015` strategy changes prompt caching behavior according to what it does with `thinking` blocks from earlier assistant turns. Blocks that stay in context leave the cache intact, which permits cache hits and lowers input token costs. Blocks that get cleared invalidate the cache at the spot where the clearing happens. Its `keep` parameter is where a developer chooses between cache performance and available context window. The strategy, called thinking block clearing, is part of the Claude API's beta context editing (header `context-management-2025-06-27`).